Anthropic's test impact analysis service, which selects tests for each code change, was already showing strain by October 2025, when the team was paged two days straight. The first patch was to double the cores running the service. Sachin Malhotra noted in his September 2026 article that ownership was murky: no one wanted to own another piece of infrastructure, and the continuous integration (CI) team had larger priorities.